An SEO audit assistant built on Claude Sonnet 5.5 has a custom tool that crawls a client's whole website, which takes several minutes. To avoid a frozen chat, the developer answers the call with an ordinary result reading "crawl started." An ordinary `tool_result` is a final result, though, so it ends the call.

Async tools on the Messages API handle this case, and Claude Sonnet 5.5 is among the select models that support them on the Claude API. Two things are needed. The application answers the crawl call with a `tool_result` block whose `status` is `"running"`, which leaves the call open. It also declares the wait tool in `tools`, which Claude Sonnet 5.5 calls when it has nothing else to do or say until a result arrives. The application answers the wait tool, runs the crawl, and sends the outcome later in another `tool_result` block.